**Why capped advice tends to fit its limit**

Capped advice is not simply a long answer with its end removed. The consulted model is told by the server how many tokens it has left, and it sizes its guidance accordingly, although truncation remains possible if it reaches the ceiling. This budget signal comes with the `max_tokens` field on the tool definition of Claude Platform's beta advisor tool (`advisor_20260301`) in the Messages API, where an executor model asks an advisor model for a plan or course correction.